A backend engineer named Lucía has two problems on the same afternoon. One Model Context Protocol (MCP) SDK crashes every time she runs the same five steps, and she also can't work out how to use MCP for her next task. Her plan is to paste both into the project's chat server and wait.

The MCP Contributor Discord is the wrong place for either, because it is not a support channel. It serves people working on the protocol and its projects. The crash is a reproducible bug, so Lucía should report it as an issue on the repository it affects, which here is that SDK's own repository with its own issue tracker. For her question about using MCP, the starting point is the MCP documentation.